**Q: We run a tool-using agent on an Anthropic SDK and also submit batch jobs. I figure resuming paused Claude turns is independent of all that, so I can enable it and leave the rest alone. Right?**

That assumption doesn't hold. Resumable Messages, in beta on the Claude Messages API under the header `resumption-2026-10-08`, has specific rules for four areas: the SDK, tools, message threads, and the Message Batches API.

Two examples affect your agent. When a response ends with `stop_reason` `tool_use`, you add its `content` to the turn's `assistant` message and account for earlier responses in the turn, which can contain tool calls too. The SDK's streaming helpers also move an incomplete block from `content` to `incomplete_content`.

The rules for all four areas are on the page about Resumable Messages with other features: https://platform.claude.com/docs/en/build-with-claude/resumption-special-cases